**Q: Why does Claude Opus 5 take `thinking: {type: "disabled"}` in our chat service but reject it in a job that runs at `max` effort?**

The effort level decides it. Claude Opus 5 accepts disabled thinking only when `effort` is `high` or below. Pairing it with `xhigh` or `max` makes the Claude API return a 400. This combination is accepted:

```json
{
  "thinking": {"type": "disabled"},
  "output_config": {"effort": "high"}
}
```

Deleting the `thinking` param would also clear the error, but it changes what the job does. Thinking is on by default on Claude Opus 5, so a request without the param runs adaptive thinking. For no thinking, keep `disabled` and lower the effort. To stay at `max`, leave thinking on.